Making content easier to discover and getting users more engaged are the two aims behind an automated metadata effort that covers millions of user-uploaded documents. Descriptive information about each file, of the kind that includes titles, descriptions and categories, helps people find relevant material. The company doing this across its global platforms is Scribd, Inc., and Anthropic's case study reports that it relies on Claude to produce that high-quality metadata.